`onUserShareStatusChanged` is the method that a Windows app overrides, in a class derived from `IZoomVideoSDKDelegate`, to handle screen share changes in the Zoom Video SDK. It receives a share helper, the user and the share action. The example in the Zoom plugin's guide exits at once when `pShareAction` is null, then reads the share's status and type:

```cpp
void onUserShareStatusChanged(
    IZoomVideoSDKShareHelper* pShareHelper,
    IZoomVideoSDKUser* pUser,
    IZoomVideoSDKShareAction* pShareAction) override 
{
    if (!pShareAction) return;
    
    ZoomVideoSDKShareStatus status = pShareAction->getShareStatus();
    ZoomVideoSDKShareType type = pShareAction->getShareType();
    // ...
}
```